**`OrSymbol` accepted strings; Ruby SDK v2 fields do not type-check with them**

`Type::OrSymbol` was a Sorbet alias in the Claude Ruby SDK's one-value enum modules, and it allowed a `String` as well as a symbol. Ruby SDK v2 (API version `2026-10-21`) removes it and `Type::TaggedSymbol` along with those modules, and the fields are now a `Symbol`. As a result, `.new(type: "text")` fails type-checking under Sorbet; omit the keyword or pass `:text`. For RBS users, each class's `type_` alias is removed and the field is typed as the literal, such as `:text`.